**My understanding is that Anthropic's sector-overview skill always writes a neutral report on public companies. Is that right?**

No, both of those are choices made during scoping. The first step of the sector-overview skill, in the market-researcher plugin of anthropics/financial-services, settles five things:

- **Sector or subsector:** which industry, and how narrowly it is defined.
- **Purpose:** client report, internal research, pitch material or idea generation.
- **Depth:** a high-level overview of 5-10 pages or a deep dive of 20-30 pages.
- **Angle:** a neutral landscape or a thematic thesis, such as "AI infrastructure buildout".
- **Universe:** public companies only, or private ones included.

A report can therefore argue a thesis and cover private companies if it is scoped that way.